Who moves first when a Claude Enterprise MCP tunnel token gets out? Cutting off access starts with someone in the Owner or Primary Owner role, and it starts without delay. The remaining work, meaning every step where no Owner is named, falls to the engineer running the tunnel stack. The Owner acts on the tunnel's page, reached in claude.ai at https://claude.ai/admin-settings/tunnels, the address of **Organization settings > Tunnels**.